**Why a stray log line breaks the token**

Claude Desktop on 3P takes the whole trimmed stdout of a token-printing script as the bearer token when the script emits a bare token, so no banner, prompt or log message may share that stream. Diagnostic text belongs on stderr, which the app logs and does not otherwise act on. The only alternative stdout format is one JSON object, and exit code `0` is required in both cases. These are the rules for a credential helper.